**How to run a background compaction on the Claude API, step by step**

Background compaction (beta, header `compact-2026-09-04`) asks the Messages API for a summary of a conversation, returned as a compaction block, without pausing that conversation. The procedure has four steps, whichever SDK language you use.

1. **Send and count.** Send the compaction request with the history exactly as it is now, and write down how many messages went into it. You need that number later: the history will be longer by the time the result comes back, and the new messages have to survive the swap.

2. **Carry on.** Keep making ordinary requests on the full history and append each new turn. Leave existing messages unedited. Hold off on any further compaction request until this one has either been swapped in or has failed.

3. **Swap.** Look at the response's `stop_reason`. When it is `"compaction"`, remove from the front of the history precisely the messages you sent and insert the returned message where they were. Turns added since step 1 remain, following the block. With a request that held messages 1 to 5 and a conversation that gained 6 to 8 in the meantime, the result is the block, then 6, 7 and 8.

4. **Use it right away.** The first request after the block arrives should carry the swapped history. Doing so keeps valid the thinking that was produced while the summary was being written.

Step 3 has a second branch. Any `stop_reason` other than `"compaction"` means that no summary was produced. Treat that as the failure mentioned in step 2: keep the full history as it is. Nothing is pending any longer, so a new compaction request may then be started.